Over a year, developers at a game studio connected the internal search service to Claude Code in their own ways. Some added a server called `search` for themselves, one repository defines it for the project, and a plugin points at the same address. The tools lead wants one official definition without chasing down each copy.

Providing the server through `managedMcpServers`, a managed setting in Claude Code v2.1.259 or later, settles the overlaps. A provided server takes precedence over a server with the same name in local, project or user scope. It also takes precedence over a plugin server or claude.ai connector that points at the same URL. So the lead names the entry `search` and uses the shared URL.

One per-run exception remains when `managed-mcp.json` isn't deployed: a server passed with `--mcp-config` under that name replaces the provided one for that run, subject to `allowedMcpServers`.